`oauth_app_id` is the query parameter that carries your app's client ID when you check a customer's link status with `GET /v1/user_profiles/{id}` in Claude Platform OAuth (beta). The Anthropic SDK doesn't send this parameter. For that reason the check is made over HTTP directly, for example with cURL, where `ANTHROPIC_AUTH_TOKEN` holds the operator service account's access token:

```bash
curl "https://api.anthropic.com/v1/user_profiles/uprof_01HV9Z?oauth_app_id=clid_01ABcDeFgHiJkLmNoPqRsTuV" \
  -H "authorization: Bearer $ANTHROPIC_AUTH_TOKEN" \
  -H "anthropic-version: 2026-10-21" \
  -H "anthropic-beta: user-profiles-search-2026-08-30"
```